**Worked example: a first session with the Python MCP client**

Priya has a Model Context Protocol (MCP) server that starts with `python server.py` and has a tool named `list_files`. She tries it with the example `client.py` from the MCP docs (2026-07-28 version), built on the Python MCP SDK 2.4.0 or higher and set to `claude-haiku-5-5`.

Her first attempt, `uv run client.py`, names no server. The client prints `Usage: uv run client.py <server_command> [args...]` and exits with status 1. She tries again:

```bash
uv run client.py python server.py
```

Now `sys.argv[1:]` is `["python", "server.py"]`, and `main()` passes that list to `connect_to_server`. Priya has not set `ANTHROPIC_API_KEY` yet. The key is checked only after connecting, so the client still lists the server's tools, which confirms that the connection works. It then reports the missing key and returns without opening the chat loop.

After adding the key she runs the same command and reaches the prompt. The client reads it with `await asyncio.to_thread(input, "\nQuery: ")`. A direct `input()` call would block, whereas the worker thread leaves the event loop able to serve the MCP connection while she composes her question.

Suppose Claude requests `list_files`, and the result's `structured_content` is a list of three entries. That field holds data that the application can use directly, and the client uses it for a count:

```python
if isinstance(result.structured_content, list):
    final_text.append(f"[{tool_use.name} returned {len(result.structured_content)} items]")
```

Her output includes the line `[list_files returned 3 items]`. Structured content that is not a list produces no such line.